**Is someone else using our researcher's Claude Science account?**

*The Compliance API shows `claude_science` sessions under her user ID that only name a conversation, and she says she didn't open them.*

Entries like that match the app's own background work. For the Claude Science desktop app, the local session list (sessions on users' machines, available to Claude Enterprise organizations) can include separate sessions for tasks such as naming the conversation. On newer app versions, the background work also includes the reviewer and delegation tracks.

Older app versions behave differently: some of that work shows up as extra messages inside the conversation's own transcript. Both forms are expected, so an export should handle additional sessions as well as additional messages.